An MCP connector (beta) call in the Claude Python SDK goes through `client.beta.messages.create`. It names the beta flag, defines the remote MCP server, and adds a toolset that refers to that server, here with Claude Opus 5.6:

```python
client.beta.messages.create(
    model="claude-opus-5-6", max_tokens=1024,
    betas=["mcp-client-2025-11-20"],
    mcp_servers=[{"type": "url", "url": "https://example/sse", "name": "example-mcp"}],
    tools=[{"type": "mcp_toolset", "mcp_server_name": "example-mcp"}],
    messages=[...],
)
```

The string `example-mcp` appears twice because the toolset finds its server by that name.